**Q: Which part of the MCP protocol limits what a local server can access on my laptop?**

No part of it does. The Model Context Protocol (MCP) does not govern a local server's access to your machine. What governs that access is how you run the server process.

A local MCP server is an ordinary operating system process under your user account. Launched with no restrictions, it inherits your environment variables, reads any file your account can read and connects outbound to anywhere on the network. If you want it to have less than that, you have to change how it is run, for example by starting it inside a container, sandbox or VM.